**Q: My async Claude stream in Java only has a lambda for chunks. How do I find out that the stream ended, or that it broke halfway?**

Give `subscribe()` an `AsyncStreamResponse.Handler` in place of the lambda. In the Anthropic Java SDK this handler has `onNext`, which receives each `RawMessageStreamEvent`, and `onComplete`, which receives an `Optional<Throwable>`. A present value means the stream failed. An empty one means all chunks have been delivered.

```java
client.async().messages().createStreaming(params).subscribe(new AsyncStreamResponse.Handler<>() {
    @Override
    public void onNext(RawMessageStreamEvent chunk) {
        IO.println(chunk);
    }

    @Override
    public void onComplete(Optional<Throwable> error) {
        if (error.isPresent()) {
            throw new RuntimeException(error.get());
        } else {
            IO.println("No more chunks!");
        }
    }
});
```

`client` is an `AnthropicClient` and `params` a `MessageCreateParams`. The example is written for JDK 25, which supplies `IO.println`.